**Q: When I can't remember a class name in the Anthropic C# SDK, I write a little reflection program and `dotnet run` it. Is there something quicker?**

Search the installed assembly directly:

```bash
strings ~/.nuget/packages/anthropic/*/lib/*/Anthropic.dll | grep -i <term>
```

That command is fast and sufficient for locating class and property names. Write your `Program.cs` with the names it finds and compile. If a member name is wrong, the compiler points at it within a few seconds:

```text
error CS1061: 'X' does not contain a definition for 'Y'
```

A reflection probe costs more because the first compile under `dotnet run` is slow, enough that many environments send it to the background and leave you polling for the result. Searching with `strings` and then reading compiler errors gets the answer sooner.